`image`, `svg`, `html`, `pdf`, `json` and `text` are attachment kinds that the claude-api skill's full eval viewer, `build-report.mjs`, displays when showing artifacts from a Claude app's eval. The first two appear inline. An `html` attachment loads in a sandboxed iframe that scrolls. A `pdf` opens in the browser's native viewer, while `json` and `text` are printed in a `<pre>` block. Every one of them carries a Hide/Show toggle. The lite report renders none of these kinds.